The marketing team at a furniture retailer used Claude in Chrome and Claude Design all week, yet Henrik, the cost analyst, finds none of it under the campaign's charge code.

The code comes from project tags, a beta feature on Claude Enterprise plans that reports spend in projects by the organization's own codes. Both products are outside its reach. Project tags don't apply to:

- Claude Code on the web, except in projects on the new version
- Claude for Office
- Claude in Chrome
- Claude Design
- Claude in Slack and Microsoft Teams
- Artifacts
- Voice mode
- The Claude API or the Claude Console
- Claude Code through Amazon Bedrock, Google Cloud Vertex AI, a gateway, or an API key

Chat inside the campaign's tagged project is reported by project, so Henrik can expect that work under the code, though usage covered by seats isn't counted.